While assembling test questions for a sports-desk assistant, an editor wonders whether every question has to be one that the model can get right. The Claude Cookbook recipe "Building evals" (March 3, 2024) includes one that the model was expected to miss: "Who won the super bowl in 2024 and who did they beat?" A comment beside it says that Claude should get it wrong because the event came after its training cutoff.

The golden answer, the reference used for grading, still gives the true result: the Kansas City Chiefs defeated the San Francisco 49ers. In the recorded output, the model replied that the 2024 Super Bowl had not yet taken place. The recipe's code sets the model to `claude-opus-4-8`, and that reply is one saved run. The editor can add a similar item with the correct result as its golden answer.